The pitch-deck skill in Anthropic's financial-services repository requires that slide boxes at the same hierarchy level use identical font sizes. It names the pairings: "Segments Included" must match "Segments Excluded", "Definition" must match "Scope Rationale", and left-column bullets must match right-column bullets. All block labels must match each other, as must all section headers. The skill also requires bullets within one section to agree in symbol, size and indent.